Imagine an interview transcript where each speaker turn should be cited as one unit, or a checklist where each bullet should stand alone. Sent to Claude as plain text or as a PDF with citations enabled, that material would be divided into sentences by the Claude API, since automatic splitting is the default for both formats. To set the boundaries yourself, place each turn or bullet in its own content block, because one format leaves your blocks unchanged. In the citations feature, which returns the passages supporting each claim, that format is the custom content document.